**Sometimes I want a Claude Managed Agents session ready before I know the user's request. Must I supply starter events, or can I leave them out?**

You can leave them out. `initial_events`, the array of events sent at creation, is optional in Claude Managed Agents (beta), and an empty list is equivalent to omitting the field. These two Python SDK calls therefore behave the same way:

```python
session = client.beta.sessions.create(
    agent=agent.id,
    environment_id=environment.id,
)

session = client.beta.sessions.create(
    agent=agent.id,
    environment_id=environment.id,
    initial_events=[],
)
```

Neither call starts the agent loop, since only a non-empty list does that at creation. Once the user's request arrives, send it to the session as a user event to start work. Samples like these mostly need changes on Amazon Bedrock.